**Q: Can settings in the Claude API's beta browser toolset be overridden for one action, such as the element search or the form filling?**

Yes, the beta Messages reference defines config override objects for individual browser actions. `BetaBrowserFindConfig` holds the overrides for `find`, the action that locates elements from a natural-language description. `BetaBrowserFormInputConfig` holds them for `form_input`, which sets the value of a form element. `BetaBrowserGetPageTextConfig` holds them for `get_page_text`, which returns a page's visible text as plain text. These config objects are distinct types from the input objects, such as `BetaBrowserFindInput`, which carry the arguments of a tool call in its `input` field.